Contracts, research reports, customer feedback and technical documentation often express the same idea in different words, so a keyword search can miss relevant material. Claude can search such content by meaning when the organization has built semantic indexes on its documents and datasets in Databricks. Those indexes belong to AI Search, which previously went by the name Vector Search, and Claude reaches them through the Databricks AI Search Server, added to Claude as its own connector.